Sometimes you want to ask Claude Code something that depends on what the current session already knows, without pulling that session off course. In the Code tab of Claude Desktop, this is called a side question. If you also want the terminal, file editor, diff, browser, and chat visible next to one another while you work, the session lets you arrange those panes side by side.